To see which workspaces a federation rule has in the Claude API, or to give the rule another workspace, a caller appends `/workspaces` to the rule's path. Listing is done with **GET** and adding with **POST**. Either call needs an `org:admin` OAuth access token, which an Admin API key cannot substitute for. The endpoints are List Federation Rule Workspaces and Add Federation Rule Workspace:

```
GET /v1/organizations/federation_rules/{federation_rule_id}/workspaces
POST /v1/organizations/federation_rules/{federation_rule_id}/workspaces
```